The helpdesk lead at a travel company is building an intranet page for Claude Enterprise users who want to learn on their own. He had started writing tutorials himself, but the questions range from how to prompt well to how to call the API.

Anthropic provides four self-service learning resources that he can link to instead. Claude Academy offers interactive courses on Claude fundamentals, prompt engineering and advanced features, which suits beginners and people improving their prompts. The Use Case Library holds curated examples of Claude applications across different business functions, for staff who ask what Claude could do in their job. The Help Center has documentation and FAQs on Claude Enterprise. The Docs Site provides support for Claude Code and API use, so it is the link for his developers.